**Memo: our ticket classifier and the Python SDK 2.0.0 upgrade**

To the team: bumping the `anthropic` package to 2.0.0 also changes the Claude API version we call. Earlier SDK and CLI releases sent `anthropic-version: 2023-06-01` on every request. The new major versions send `2026-10-21`, and so do their Amazon Bedrock and Google Cloud clients.

Our classifier runs on Claude Sonnet 4.6 with a lowered `temperature` to make its labels more consistent. That setup does not survive the upgrade. API version `2026-10-21` answers with a 400 error when a Messages or Message Batch request includes `temperature`, `top_p` or `top_k`, even at the default value. SDK v2 has also dropped the three parameters from its types.

After we delete them, requests sample with the defaults, which include a `temperature` of 1.0. A `2023-06-01` request that omits the parameters behaves the same way. The effect on our services differs by model:

- The services on Claude 4.7 and later models accept only the defaults already, so their sampling stays as it was.
- The classifier on Claude Sonnet 4.6, a model that accepts other values, loses the consistency it got from the lower `temperature`. No other setting takes its place.

That leaves two options for the classifier. We can stop sending `temperature` and accept default sampling, or we can keep that request on `2023-06-01`.

One platform limit also applies. On Amazon Bedrock, `2026-10-21` is available only for Claude 4.7 and later models. Any Bedrock call to a model numbered 4.6 or lower has to stay on the SDK version it uses today until it is switched to a Claude 4.7 or later model.